**Design note: adding a fallback model to a Claude API harness that keeps thinking blocks**

*Goal.* When the primary model is unavailable, our harness sends the ongoing conversation, including earlier `thinking` blocks, to a second model. Like cost routing to a cheaper model or a mid-conversation upgrade, this puts several models on one conversation. It therefore brings in the model check, which tests whether the current model reads blocks from their producer, next to the prefix check, which tests whether the preceding conversation is unchanged.

*Availability risk: none from the switch.* As of 2026-09-03, a model change does not make the API fail a request. Moving up, moving down, going away and back, and moving down while also editing history each return 200. That holds for both values of `prefix_mismatch_behavior`, `"error"` and `"drop_block"`, as observed with `claude-opus-5`, `claude-opus-5-5`, `claude-fable-5` and `claude-fable-5-1`.

*Quality risk: depends on direction.* Direction decides whether prior reasoning reaches the model, and it has no bearing on success. Claude Fable 5.1 reads thinking from Claude Opus 5, but Claude Opus 5 does not read thinking from Claude Fable 5.1. A fallback from Fable 5.1 to Opus 5 answers without those blocks for that request.

*Platforms.* We need no per-platform compatibility table. If one model reads another's blocks, it does so wherever both models are offered, Amazon Bedrock and Microsoft Foundry included. Older notes that limit a pairing to named platforms are out of date. The separate account rules for preserved thinking continue to apply.

*Decision.* Ship the fallback, keep the history intact, and accept that downgraded turns run without the Fable 5.1 reasoning.